Surface proteins that differ between two clusters are tested separately from genes in the CITE-seq workflow of Anthropic's Bio-Research plugin. The totalVI reference in its scvi-tools skill reuses the RNA call on the trained model, keeping `groupby="leiden"` and the cluster labels `"0"` and `"1"` unchanged. The only difference between the gene comparison and the protein comparison is one extra argument to `differential_expression`, namely `mode="protein"`.

```python
de_rna = model.differential_expression(groupby="leiden", group1="0", group2="1")
de_protein = model.differential_expression(groupby="leiden", group1="0", group2="1", mode="protein")
```